An Owner or Primary Owner who wants to move a Claude Team plan off monthly billing and onto an annual plan can start in the Billing settings. There, a banner states that the team is currently on the monthly plan. The control to click at that point is the button labeled "Switch to Annual."